`user_actor` and `service_account_actor` are the two `type` values found in the `principal` field of an API key returned by the Claude Admin API. The principal is the identity that the key acts as. A `user_actor` principal carries a `user_id` and marks a personal key. A `service_account_actor` principal carries a `service_account_id` and marks a service account key, which acts as a non-human identity. Workspace keys have neither type, because their `principal` is `null`.

```json
{"type": "user_actor", "user_id": "user_..."}
```

```json
{"type": "service_account_actor", "service_account_id": "svac_..."}
```